**Q: New to the Compliance API. Remote transcripts have no default retention period, so why would I bother copying scheduled task runs out?**

Because the user who deletes a task takes its sessions with it. Remote session transcripts, such as Cowork in the cloud, have no default retention period, but a user can delete a scheduled task at any time. The sessions that its runs started are then deleted, you cannot recover them through the Compliance API, and the Activity Feed doesn't record those deletions.

If your Claude Enterprise organization has transcripts that it must keep, export them on a regular schedule: list the remote sessions and retrieve the transcripts with a Compliance Access Key that has `read:compliance_user_data`. The list omits most runs of Claude Code cloud scheduled tasks.